**Q: Where do I tell Claude Desktop which websites and package servers it can reach? We're on Claude for Government, and I'd like to avoid typing in every subdomain by hand.**

Use the **Allowed network hosts** setting on the Config page. It holds the egress allowlist, the list of outbound hosts available to certain Claude Desktop tools, such as Cowork shell commands and the web fetch tool in Chat and Cowork. An administrator can enter three kinds of values:

- An exact hostname, for one specific host.
- A wildcard pattern such as `*.example.com`, which saves you from listing subdomains one at a time.
- A single `*`, which allows all outbound traffic.

The list doesn't cover everything the app does on the network. Web search and connector traffic fall outside it.